The longer an autonomous task runs, the more Claude has to confirm correctness by itself, since a person is not giving feedback continuously. A developer whose Claude agent builds UI over several context windows should therefore equip it with a way to verify that UI. Suitable verification tools include a browser automation MCP server, the browser use tool, or the computer use tool.